**Decision guide: choosing among the crisis resources shown in Claude**

Claude may display two kinds of crisis support: helplines staffed by trained people, and a digital safety plan from Koko, a nonprofit that makes free, anonymous mental health tools. A safety plan is a short personal guide to your warning signs, coping steps, and people to contact. The right starting point depends on your circumstances.

- **You are in immediate physical danger, injured, or having a medical emergency.** Contact emergency services (911 in the US and Canada, 112 in much of Europe) or go to the nearest emergency room.
- **You are in crisis or thinking about hurting yourself now.** Contact a helpline through claude.findahelpline.com. The safety plan is no substitute for this support.
- **You would rather not talk on the phone.** Look for a helpline with text or online chat, which many offer alongside calls. The optional safety plan is also fully digital.
- **Your concern is for somebody else.** Helplines take these contacts too, and they can advise on approaching the situation and on being useful to the person you care about.
- **You live outside the United States or prefer another language.** Countries around the world have helplines, and many work in local languages; claude.findahelpline.com finds the ones in your region. The safety plan is currently offered in English, German, Spanish, French, Italian, Portuguese, Russian, Japanese, and Chinese, and further languages are added regularly.
- **You reached a helpline and have to wait.** The safety plan can be completed during that time.
- **You feel a little steadier and want to prepare.** This is the best time to make a safety plan, so that it is ready when things get harder.